**The 30-day life of a Linked billing DNS record**

Thirty days is how long a domain-proof TXT record for a Linked billing app (Claude Platform OAuth, beta) can be used. The period begins the first time the Claude Console shows the record, regardless of when it is added to DNS. Past that point, **Check** says that the record has expired. The fix is to add a fresh one to the domain's DNS, obtained with the **Get a new record** button.